A product launch is hours away, and Claude won't answer in the marketing team's Slack channel because of guest accounts. Yuki thinks they belong to an agency whose project ended months ago. The person who manages Claude's settings is on a flight.

Yuki doesn't need a settings change. When Claude Tag, the product that puts Claude in Slack, replies "Claude doesn't respond in channels that include guests," one fix is on the Slack side. She opens Channel details -> Members, filters by "guests", and removes them. If the guests need to stay, she moves the conversation to a channel with no guests.

Neither route changes any settings, so no other channel is affected. Removing the guests also restores workspace search, which Claude can't do from a channel that includes guests. A mention that gets a reply confirms the fix.